Averaging hides what each caller actually experiences. If a project's Claude API calls come partly from people using it interactively and partly from a job that runs every night, one combined latency number describes neither group accurately. The remedy is to keep the traffic kinds apart through the whole investigation: profile the interactive path by itself, rank the changes worth trying for it, report on it, and repeat those three steps for the nightly job.